An engineer at a freight-tracking company had already connected the firm's AWS account to Anthropic. She expected its Claude Platform organization to get attached when she rechecked the account, but it didn't, and her plan was to keep clicking until something changed.

The button she used is **Refresh** on a linked cloud account in the Verification Portal. It can finish without linking a Claude Platform organization, and the message it displays determines the remedy.

“No Claude Platform organization was found for this account” calls for another **Refresh** in a few minutes, provided the organization was created recently.

“The Claude Platform organization on this account is already managed under another Verification Portal profile” calls for something else: signing in as an admin of that organization, or contacting Anthropic support.

She should read the wording on screen first and then take the step that matches it.